Suppose an undocumented parameter has to reach `client.messages.batches.retrieve()` in the Anthropic TypeScript SDK. Because that method has no query or body parameters itself, the SDK discards extras without reporting it, and it does the same on `DELETE` requests. The fix is to move the value into the request options, the final argument, under `query` or `body`:

```typescript
// id holds the message batch ID
await client.messages.batches.retrieve(id, {}, { query: { baz: "value" } });
```

When the addition is a header, put it in the `headers` request option.